**Q: I'm new to Claude Code plugins. How do I point my repo at our team's plugin marketplace, and how do I choose which plugins are switched on?**

Those are two jobs with two settings. `extraKnownMarketplaces` registers plugin marketplaces for a repository or an organization. `enabledPlugins` turns individual plugins on or off per scope, where a scope is one of the places Claude Code reads settings from.

Both keys can go in any settings file: `~/.claude/settings.json` (user), `.claude/settings.json` (project), `.claude/settings.local.json` (local), or managed settings deployed by your organization. For a repository, the project file `.claude/settings.json` is the matching location for `extraKnownMarketplaces`.